**Q: In the Claude API's RBAC group member response, `created_at` is when the user's account was created, right? And is it Unix seconds?**

Not quite, on both counts. In an `RBACGroupMember` object, which Add RBAC Group Member returns, `created_at` records when the User was added to the RBAC Group. It is a string holding an RFC 3339 timestamp in date-time format, such as `"2024-10-30T23:58:27.427722Z"`, so parse it as a date-time and not as a number. The same object carries `email`, which is the email of the User, for example `"user@example.com"`. Both fields come from the RBAC Groups API, available to Claude Enterprise organizations only.